**Q: What does `requires_action` mean? My Claude Managed Agents session went idle with that stop reason and I'm not sure whether my Ruby code should reply to the idle event.**

A: It means that the session isn't finished and is waiting on your client, for example for a decision on a tool call that paused for approval. Keep streaming when you see it.

The reply doesn't belong at the idle event. Answer each call at that call's own event: when an `:"agent.tool_use"` or `:"agent.mcp_tool_use"` event has `evaluated_permission == :ask`, send a `user.tool_confirmation` with that event's `id` through `client.beta.sessions.events.send_`, denying if nobody is watching. The idle branch only has to avoid leaving too early:

```ruby
case event.type
in :"session.status_idle"
  break unless event.stop_reason.type == :requires_action
else
  # tool-use events are answered in their own branches
end
```